Hana leads a team whose monorepo holds both kinds of instruction file. Most packages have an `AGENTS.md`, the top level has a `CLAUDE.md` that pulls in the top-level `AGENTS.md` with an `@` import, and one package's `CLAUDE.md` is just a link to its `AGENTS.md`. She wants Claude Code to see all of it, with nothing repeated.

The `claude-md-and-agents-md` value of `instructionFiles`, the option of Claude Code's built-in agents-md plugin, does this. Every `AGENTS.md` is loaded beside `CLAUDE.md`, up and down the tree. A file that `CLAUDE.md` already `@`-imports, or is a link to, is not loaded a second time; the plugin compares by path first, then by content.

```json
{
  "pluginConfigs": {
    "agents-md@builtin": {
      "options": { "instructionFiles": "claude-md-and-agents-md" }
    }
  }
}
```

This entry works in user settings, `--settings` or managed settings.